**Decision guide: does the SNOMED CT Terminology connector fit the job?**

These questions help in deciding whether to add the SNOMED CT Terminology connector to Claude.

**Is the work based on SNOMED CT?** The connector serves this clinical terminology. Its marketplace listing calls SNOMED CT the world's most comprehensive one and reports its use in electronic health records across more than 80 countries.

**Which edition is needed?** The connector works with every SNOMED CT edition available on the connected backend, including the International, US and Australian editions. For any other edition, what matters is whether the backend has it.

**Does the job involve value sets?** Expansion of value sets is supported, and it uses Expression Constraint Language (ECL).

**Are tools for listing versions or searching concepts wanted?** Four tools carry the `snowstorm_` prefix:

- `snowstorm_get_concept_native`
- `snowstorm_list_codesystems`
- `snowstorm_list_versions`
- `snowstorm_search_concepts`

The prefix matches the name Snowstorm, and the connector sits in front of a configured Snowstorm instance as a proxy.

**Should the connector remember earlier queries?** It does not. The proxy is stateless, and between one request and the next it holds neither query content nor personal data. A plan that relies on the connector to store the content of past searches would not match how it operates.